**Q: I've never written a landing page. If I ask the draft-content skill in Anthropic's marketing plugin for one, which pieces should come back?**

A: The skill, in the anthropics/knowledge-work-plugins repository, lists these parts for landing page copy:

- A headline and subheadline.
- Copy for the hero section.
- Value propositions, written as 3-4 benefit-driven bullets or sections.
- A social proof placeholder that suggests where a testimonial or stat should go.
- Primary and secondary CTAs (calls to action).
- Suggestions for an FAQ section.
- A suggested meta title and meta description for search engine optimization.

The social proof item is a placeholder with a suggested placement, so the testimonial or stat itself is left to be filled in.